**June 2026 tool updates in Anthropic's TypeScript SDK**

Lazy parsing of a tool's partial JSON input during a stream started on 2026-06-18 in the Anthropic TypeScript SDK. The version responsible, 0.105.0, also added a new tool for running code, identified as `code_execution_20260120`. For fetching web content with the tool dated 20260318, the support came eleven days later, on 2026-06-29, in version 0.107.0.